`str_replace` is a command of the Claude API's text editor tool (`text_editor_20250728`) that swaps one piece of text in a file for another. Its inputs are `path`, `old_str` and `new_str`. The application, which executes the edit, replaces exactly one occurrence of `old_str` with `new_str`. If `old_str` has no match in the file, or matches more than once, the application must return an error.